Teams that want a Claude Managed Agents (beta) agent definition kept under version control can write the agent as a file and sync it from the command line. The application still needs the agent's ID so that every run can load it and call `sessions.create()`. That ID ends up in `claude-lock.json`, and the command that performs the sync and writes it is `ant apply`.